Rafael must brief his firm's risk committee on Thursday about a large holding, and a colleague wants the same material for the next morning meeting. He needs something short that he can hand over.

The last step of the thesis-tracker skill, which ships in the equity-research plugin of Anthropic's anthropics/financial-services repository, produces a thesis summary. The skill describes it as suitable for morning meeting discussion, portfolio review or risk committee presentation, which covers both of Rafael's audiences. The format is concise markdown or a Word document. It contains three things: the scorecard, a table showing how each supporting argument of the investment thesis is tracking; the recent updates; and the current conviction level, rated High, Medium or Low.

According to the repository, such output is draft analyst work product for review by a qualified professional, and the user is responsible for verifying it.